Stefan sets up a session-scoped scheduled task in Claude Code to produce a test-results page while he is at lunch. He comes back to find the session waiting on an approval, although pages he requests by typing usually go straight through.

The page is a Claude Code artifact, a live web page published to a private claude.ai URL. Outside `bypassPermissions` mode, Claude Code asks before the first publish of each artifact when the turn was started by a session-scoped scheduled task firing instead of by a prompt he typed. The same check applies when the session is in plan mode: each artifact's first publish needs approval. In auto mode, the classifier reviews the publish in place of asking him. Stefan should therefore expect to approve the first publish of every new artifact that the task's turns create.